"Building effective human agent teams," the first post in Anthropic's series on building human-agent teams, described three capabilities for agents: persistent memory, their own credentials, and shared context. Anthropic's later article in the series, "Agents you can coach: how Asana builds human-agent teams with Claude," refers back to that list. It says that once work has been given structure, such as Asana's projects and tasks, agents can act on it using those three capabilities.